A dashboard panel that counts unexpected failures in Claude Code has shown zero for the payments team all month, while other teams report a handful. Tomasz, who built the panel, suspects a broken collector, yet prompt events from that team arrive normally.

The panel queries `claude_code.internal_error`, the OpenTelemetry event that Claude Code logs when it catches an unexpected internal error. Claude Code does not emit this event in four situations: when it runs against Amazon Bedrock, when it runs against Google Cloud's Agent Platform, when it runs against Microsoft Foundry, or when `DISABLE_ERROR_REPORTING` is set.

The payments team uses Claude Code through Amazon Bedrock, so their zero means that the event is never sent and says nothing about how many errors occurred. For any other silent team, Tomasz should check which provider it uses and whether `DISABLE_ERROR_REPORTING` is set on its machines.